**Checkpoints and permissions in Claude Code**

Checkpoints and permissions are the two safety mechanisms in Claude Code, Anthropic's agentic assistant for the terminal. Checkpoints let you undo file changes: Claude Code snapshots the files Claude edits so that they can be restored. Permissions control what Claude can do without asking you. Checkpoints cover file changes only, so actions on remote systems are left to the permission mode and permission rules.